# Troubleshooting: Finding the Stage of an Official MCP Extension

**Symptom.** You want to know whether an official Model Context Protocol (MCP) extension is Experimental, Beta or Stable, and neither its name nor its repository seems to tell you.

**The identifier won't help.** An extension keeps one identifier across all stage changes, so `io.modelcontextprotocol/oauth-client-credentials` carries no information about maturity.

**The repository name won't settle it.** Official extensions are hosted at https://github.com/modelcontextprotocol/ in repositories prefixed with `ext-`. A single repository may contain several related extensions, each at its own stage, so one extension's stage can't be inferred from its neighbor's.

**Check the specification's directory.** Within the repository, the location of an extension's specification indicates its stage:

```
specification/experimental/
specification/beta/
specification/stable/
specification/archived/
```

The first three match the lifecycle stages. The `archived` directory receives two kinds of extension, those promoted to the core specification and those that have ended, so finding a specification there doesn't by itself mean that it was abandoned.

**If the directories are missing or seem out of date.** Repositories created before the lifecycle existed are still being moved to this layout. The reference for an extension's current stage is the set of tables on the MCP Extensions Overview page at https://modelcontextprotocol.io/extensions/overview.

**Example.** The `modelcontextprotocol/ext-auth` repository covers supplementary authorization mechanisms beyond the core specification. The tables list two extensions for it. OAuth Client Credentials defines machine-to-machine authentication with the OAuth 2.0 client credentials flow, and Enterprise-Managed Authorization is a framework for centralized access control in enterprise environments. Both are listed as Stable.